All week, Claude has answered Jonas in the #events-planning Slack channel. Today he wants to work through a venue shortlist privately, and Claude isn't working for him in direct messages (DMs). He is about to open a ticket with IT.

One check comes before the ticket. When Claude Tag, Anthropic's Claude agent in Slack, works in channels but not in DMs, the first thing to confirm is that the user's Claude account is connected. One-to-one DMs run on the person's own Claude account rather than on the organization's agent, which is why channels can work while DMs fail. Jonas sends a DM to `@Claude`, and if his account isn't connected, Claude prompts him to connect it. His seat must qualify too: either a seat that includes Claude Code or, on the Enterprise plan, Cowork access on a **Standard** seat or a usage-based **Chat** seat.